The Conviso MCP Server, a Claude marketplace plugin that exposes the Conviso Platform to Model Context Protocol (MCP) clients, includes a set of read tools. They cover companies, projects, issues, assets, tickets, requirements and applications. They also reach scan histories, SBOM/supply-chain components (an SBOM is a software bill of materials), AI-pentest artifacts and executions, and threat-model artifacts. Write tools are offered in addition to these.